`guided-portfolio-builder`, a skill in the BlackRock Advisor Center plugin listed in the Claude marketplace, builds, imports, modifies or clones portfolios. It takes these actions only after the advisor confirms both the holdings and the write action. According to the plugin's listing, it is used for requests such as building a portfolio from tickers or weights, or creating a portfolio from a statement.